**Starting from the newest event leaves calls unanswered**

A client that resumes at the latest event misses any tool call the agent made during the gap, and a call keeps waiting until it has a result. The fix is to look at the earlier events and answer what was requested in your absence. This is part of reconnecting to a Claude Managed Agents (beta) session with async tools, in which the agent makes calls from scripts and continues its work meanwhile.